**Reading past an error in a Managed Agents stream (Rust)**

An error reported in the event stream of a Claude Managed Agents session (beta) doesn't by itself mean the work is over. Should the session abandon the turn, `SessionStatusIdle` or `SessionStatusTerminated` comes next, so the exit logic belongs in those arms. The arm for the error has no `break` and only prints the `error` field of the `SessionError` event.

```rust
use anthropic::types::beta::sessions::events::BetaManagedAgentsStreamSessionEvents as Event;

while let Some(event) = stream.try_next().await? {
    match event {
        Event::SessionError(event) => eprintln!("Session error: {:?}", event.error),
        Event::SessionStatusIdle(idle) => {
            if idle.stop_reason.kind() != "requires_action" {
                break;
            }
        }
        Event::SessionStatusTerminated(_) => break,
        _ => {}
    }
}
```